The training operations console is Scenario 3 in the macOS high-level scenarios of the Meeting SDK skill, part of the partner-built Zoom plugin for Claude in the anthropics/knowledge-work-plugins GitHub repository. As described there, the console hosts meetings with role-aware controls and makes use of breakout and participant controllers. Before broad deployment, it adds upgrade compatibility checks.